# What a sandbox sees when the egress gateway is on

From inside a sandbox of self-hosted Claude Managed Agents, a secret stored as an environment variable credential never appears. The variable holds a placeholder. The real value is added further along, by the egress gateway (`cma-egress`), to requests bound for the hosts that the credential lists. This arrangement is why your own server takes such credentials only while the gateway is on. The hosted guides call them unsupported with self-hosted sandboxes, but that remark describes the hosted service and says nothing about a server you operate.

Two commands show the arrangement at work. Suppose a vault contains a credential named `GITHUB_TOKEN` that lists `api.github.com`. In a session created with that vault, ask the agent to run:

```bash
printenv GITHUB_TOKEN
curl -sS -H "Authorization: Bearer $GITHUB_TOKEN" https://api.github.com/user
```

The output of `printenv` starts with `cma_ph_`, which marks the placeholder. The `curl` call sends that same placeholder in its `Authorization` header, yet GitHub answers with the profile of the account that owns the token. The gateway made the replacement in transit.

The view from the sandbox has two edges. A request to a host missing from the server's `egress.allowed_hostnames` list is refused by the gateway with a `403` error. A program may also fail to find the gateway at all. Sandboxes advertise it through `HTTPS_PROXY` and related variables, and all internet traffic must go through it, so software that disregards those variables has no route out. Maven and Gradle, like other Java tools of that kind, fall in this group and reach nothing.